Six plus six plus four plus one gives the Messages API models that have Available status for thinking between tool calls on two platforms with matching support. The groups are six Claude Fable and Claude Mythos models (versions 5, 5.1 and 5.2 of each), Claude Opus 5.6, 5.5, 5, 4.8, 4.7 and 4.6, Claude Sonnet 5.6, 5.5, 5 and 4.6, and Claude Haiku 5.5. The platforms sharing this interleaved thinking lineup are Claude Models on Google Cloud (Google managed) and Microsoft Foundry (hosted on Anthropic).